**We're moving our browser to a hosted service. Does the built-in file policy still protect uploads?**

*We've run Claude's browser toolset with `BetaLocalFilePolicy` and a local browser, and I expect the same path checks to carry over.*

They won't carry over. The file policy that ships with the beta browser toolset, `BetaLocalFilePolicy` in the Anthropic Python SDK and `BetaNodeFilePolicy` in TypeScript, examines paths on the filesystem of whichever process is running the SDK. Its protection extends only to a browser that uses that same filesystem. A browser that doesn't share it is outside what the policy checks, so a remote or hosted browser calls for a different approach to confining files. Don't count the shipped policy as covering your hosted setup.